**No underline and no color shift after a visit**

Whether the link has been visited, hovered, focused or pressed, its words keep one color and stay undecorated. One grouped rule produces this:

```css
.claude-button,
.claude-button:link,
.claude-button:visited,
.claude-button:hover,
.claude-button:focus,
.claude-button:active {
  color: var(--claude-button-text);
  text-decoration: none;
}
```

Letter spacing is `normal`, `text-transform` is `none`, and the weight is 500. The font stack runs `ui-sans-serif, system-ui, -apple-system, "Segoe UI", Roboto, "Helvetica Neue", Arial, sans-serif`. These text styles belong to the Claude button for sign-in and Linked billing in Claude Platform OAuth (beta).